**Q: I saw `design_project_published` in our Compliance API results and got nervous. Does that mean a Claude Design file was turned into a claude.ai artifact?**

No, artifact publishing has its own activity type, `design_project_artifact_published`. The `design_project_published` activity (object `DesignProjectPublished`) from `GET /v1/compliance/activities` records that a Claude Design template or design system was published, making it discoverable by everyone in its organization.

The `design_project_id` field names what was published, for example "design_proj_01HX...". The optional `project_type` on this activity is either "template" or "design_system", which matches the two kinds of project that the event covers.